**What being specific means with Claude**

Being specific, as a prompting practice for Claude, means giving clear instructions about two things: what is wanted and how to get there. Like any tool, Claude works better when it has both. The practice is not micromanagement of the model. Its purpose is to set up the conditions under which Claude can succeed at the task.